A team's bug-triage dashboard has test fixtures full of IDs shaped like `sesn_01…`, copied from the hosted Claude Managed Agents service. Against the team's self-hosted server, new IDs arrive as `sesn_local_01…`, and someone has started writing code to strip out the extra word.

One setting makes that code unnecessary. On a self-hosted Claude Managed Agents server, `server.id_marker` decides what follows the prefix in each ID that the server creates. Its default, `local`, produces `sesn_local_01…`. The value `none` produces `sesn_01…`, the form that the hosted service uses. In the YAML settings file:

```yaml
server:
  id_marker: none
```

The servers need a restart after the edit. The setting's environment variable is `CMA_SERVER__ID_MARKER`.